Building an internal finance helper, Marcus has a project folder ready and a question to ask, but no idea how to send the question from Python and keep everything the agent says while it works.

The Python Claude Agent SDK has a three-step pattern, shown in the Claude Cookbook tutorial "The chief of staff agent" (September 12, 2025). Open a `ClaudeSDKClient` with `async with`, send the prompt with `await agent.query(...)`, then loop over `agent.receive_response()` to handle each message as it arrives.

```python
from claude_agent_sdk import ClaudeAgentOptions, ClaudeSDKClient

MODEL = "claude-opus-5-5"

messages = []
async with ClaudeSDKClient(
    options=ClaudeAgentOptions(
        model=MODEL,
        cwd="chief_of_staff_agent",
        setting_sources=["project"],
    )
) as agent:
    await agent.query("What's our current runway?")
    async for msg in agent.receive_response():
        messages.append(msg)
```

Here `cwd` names the agent's working directory. After the loop, `messages` holds the collected messages, ready for Marcus to display.